Reported disputes over a mark or a close variant can be swept when a legal research connector is available, namely CourtListener for case law and TTAB decisions. A preliminary search of the relevant classes and jurisdictions needs a trademark search connector: Solve Intelligence, Descrybe or any MCP exposing TM-registry search. Results of both kinds carry attribution to where they came from, and the trademark search also logs its date, registries, classes, exact-match vs. fuzzy setting, and whether designs were searched. Claude learns what is connected from `## Available integrations` in the practice profile when running `/ip-legal:clearance` from Anthropic's claude-for-legal repository.